**Linked billing moves the bill, not the data terms**

Linked billing (Claude Platform OAuth, beta) sends the charge for a Claude API request to your customer, yet the request still executes in your organization, under your data retention and your encryption keys. The customer's zero data retention (ZDR), business associate agreement (BAA), customer-managed encryption keys (CMEK), and IP allowlist have no effect on it.

**Warning:** don't offer Linked billing to any customer that needs HIPAA, FERPA, or customer-managed encryption key coverage for this usage.